Typing a project, artifact or member name into a lookup box on Claude Enterprise puts those words in the request URL, where logs might record them beyond the reach of the organization's key. Another category held under Anthropic's key is preserved records: specific records that Anthropic can keep in three narrow cases. Each is an exception to the coverage of CMEK, the customer-managed encryption key feature.